**Reading the earliest events of a stream in TypeScript**

Code that must see events arriving ahead of `message_start` has to choose how it reads a `MessageStream`, the object from `anthropic.messages.stream()` in the Anthropic TypeScript SDK. Iterating with `for await` returns those events, and so does `.toReadableStream()`. One route misses them. Its callback is always given an accumulated `Message` snapshot, which cannot be supplied until the message has started, so the SDK does not fire it that early. That route is `.on('streamEvent', …)`.

```ts
for await (const event of stream) {
  console.log(event);
}

// or, as the other option:
// stream.toReadableStream()
```